A team that pulls every activity from Anthropic's Compliance API into its security information and event management (SIEM) system may wonder whether changes to security control attestations need a new source of data. They do not, as long as the existing requests apply no `activity_types[]` filter that excludes them. Those changes are Security posture activities, typed `org_security_control_attestation_updated`, and they arrive through the same Activity Feed endpoint, `GET /v1/compliance/activities`, that the team reads already.